**Q: Promptable offering. Who gets EFS, when is eligibility judged, and do we drop everyone else?**

Taking those in order: with a promptable offering, Enterprise Frontier Safeguards (EFS) can go only to eligible end customers, meaning those of your own customers who meet the eligibility requirements. The moment that counts is when you first serve them, and they have to be eligible at that point.

You don't need to drop anyone. The offering's other end customers can keep using it, with standard data retention and human review in place of EFS. A promptable offering with a mixed customer base therefore ends up with two groups: eligible end customers served with EFS, and the others served under standard data retention and human review.